**Tracking Claude Science activity**

One user's Claude Science activity on one day is described in the Claude API's beta Analytics API by the object `BetaAnalyticsScienceMetrics`. Product-level reporting needs more care. When the Claude Science plugin is used in chat and Cowork, that use can land under the product values `chat`, `cowork` or `chat_cowork_unified` (Chat and Cowork unified) rather than under Claude Science's own value. Within `BetaAnalyticsProductFilter`, that own value is `science`.